Reviewers reading sampled transcripts from a Claude support chatbot can score two things. First, did Claude correctly read what the customer wanted, which next steps were critical and what a successful resolution would be? The goal is 95 percent or higher, and the metric is query comprehension accuracy. Second, did each reply deal with the specific issue raised? An LLM can grade this when the volume is large, the target is 90 percent or above, and the metric is response relevance.